**Search, get and act: comparing the Wrike plugin's tools by verb**

The Wrike plugin for Claude lists 24 tools, spanning items, comments, users, the inbox, approvals, workflows, custom item types and fields, spaces, attachments, blueprints and request forms. Each name starts with a verb, and sorting by that verb shows how the set is divided.

| Opening verb | Number of tools |
|---|---|
| `search_` | 9 |
| `get_` | 7 |
| `create_` | 4 |
| `update_`, `add_`, `prefill_`, `submit_` | 1 each |

Sixteen of the 24 therefore search for or retrieve something, while eight create, change, fill in or submit something. The balance differs from one subject to another.

**Everyday work** has both search and get tools. `search_items` and `search_spaces` find things in Wrike, while `get_item_details`, `get_items_children` and `get_my_inbox` read them.

**Custom item types, item custom fields and workflows** have search tools only: `search_customitemtypes`, `search_item_customfields` and `search_workflows`. The first name runs its words together, whereas the second separates `item` from `customfields`.

**Blueprints** pair a search tool with a create tool. `search_blueprints` looks them up, and `create_item_from_blueprint` is named for making an item from one.

**Request forms** use four different verbs, one per tool: `search_requestforms`, `get_requestform`, `prefill_requestform` and `submit_requestform`. Only the search tool uses the plural form of the noun, and the other three refer to a single form.